**When the conversation on screen no longer exists**

Priya builds an internal support console on Claude Managed Agents (beta). Whenever a colleague removes a session, her browser tab keeps showing a spinner, so she added a timer that gives up after a few quiet minutes.

The session event stream already reports this case. On `GET /v1/sessions/{session_id}/events/stream`, a `session.deleted` event is emitted when the session has been deleted. It carries an `id` and a `processed_at` date-time recording when the deletion happened. The event terminates any active event stream, and no further events are emitted for that session.

Priya can drop the timer and treat the event as the end, here in plain Python over a parsed event:

```python
if event["type"] == "session.deleted":
    print("Session deleted at", event["processed_at"])
    # stop waiting: nothing more will arrive for this session
```